The Claude API effort parameter adjusts thoroughness against token efficiency, and two of its values have clear uses in agents:

```
output_config: {effort: ...}
```

`medium` is often a favorable balance between the two goals, though "often" does not mean in every case. `max` is the value to use when correctness matters more than cost. Model support should be confirmed before setting either one.